Wen, an operations analyst at a hospital supply distributor, needs an agent to reach two sets of internal tools, one for inventory and one for shipping, each behind its own AWS gateway.

The Anthropic Terraform provider's `anthropic_beta_bedrock_agent` resource, a Managed Agents agent on Amazon Bedrock, lists the MCP servers it connects to in `mcp_servers`. Every entry requires an `aws_agentcore_gateway` attribute with two optional fields. `gateway_arn` is the gateway's ARN, and each server of an agent names a different gateway. `name` is a unique name of 1-255 characters that `mcp_toolset` configurations use to refer to the server.

```terraform
mcp_servers = [
  { aws_agentcore_gateway = { name = "inventory", gateway_arn = var.inventory_gateway_arn } },
  { aws_agentcore_gateway = { name = "shipping", gateway_arn = var.shipping_gateway_arn } },
]
```

Wen must also reference both servers from an `mcp_toolset` in `tools`, because unreferenced servers are rejected.